The Claude Security launch offer gives Claude Enterprise organizations, including those that purchased Claude Enterprise through AWS Marketplace, up to $25,000 in promotional credits in each of two consecutive months, through December 31, 2026. The credits are for usage of Claude Security, the codebase vulnerability scanner in beta. Each month runs from the organization's start date to the same date the following month, and unused credits from a month don't carry over.